**`kind=unrelated` / `pattern=foreign_prefix`**

`kind=unrelated` with `pattern=foreign_prefix` is how the Claude API's preserved-thinking check reports a thinking block that came from another conversation. The check, present on models such as Claude Fable 5.2 and Claude Opus 5.5, ties each block to the conversation that produced it. This failure points to a session-keying bug in the harness, not to a prefix edit (a change to earlier content in the same conversation). The fix is to correct the session key.